**`.catch` refusals for `prompt.submit` and `config.set` in Claude Code**

`prompt.submit` and `config.set` guards in a Claude Code mod take the same `.catch` error handler shape as a `tool.call` guard. The handler checks `next.called`, which tells whether the failed hook had already passed the event on. When it is false, return that event's refusal: `{ drop: 'the reason' }` for `prompt.submit`, `{ deny: 'the reason' }` for `config.set`. In this JavaScript, `guard` is your hook:

```javascript
on('prompt.submit', guard).catch(async ($, e, next) => {
  if (next.called) return next(e)
  return { drop: 'the reason' }
})
```